**Q: Is there an Anthropic tool for limiting what my agent can reach without running a container? And is it only for Claude Code?**

On October 8, 2025, Anthropic introduced a sandbox runtime for this purpose, released as an open source research preview. The runtime lets you define exactly which directories and network hosts your agent can access, without the overhead of spinning up and managing a container. It isn't limited to Claude Code: Anthropic says the sandbox runtime can be used to sandbox arbitrary processes, agents and MCP servers. Claude Code itself uses the runtime to sandbox its bash tool.